**Windows memory dumps and `Claude/Projects` folders inside allowed folders**

Memory dumps that Windows made are among the data that a reset of Claude Desktop on third-party (3P) doesn't remove. Another leftover applies to Claude Desktop 20.24353.0 or later: files that users add to a project can be in a `Claude/Projects` folder that the app created inside an allowed folder. Each of these stays until it's deleted separately.